The three social studies student worksheets of Anthropic's `k12-lesson-differentiation` skill, identified as `worksheet_group_a`, `worksheet_group_b` and `worksheet_group_c`, carry no teacher notes, look-fors or rationale. Each includes a vocabulary glossary, sentence stems, an "If you finish early" anchor task and an open-ended reflective prompt, in line with rubric O5 (UDL across all tiers). All four elements are pulled from `shared`, the content common to every tier, so they are identical across tiers by construction.